**How to start an AI agent program, following Anthropic's "Building effective AI agents"**

The steps below follow the approach that Anthropic recommends in its guide "Building effective AI agents". The guide claims that organizations taking this measured path consistently outperform those that over-engineer from the start.

1. **Begin with single agents.** Use them to prove return on investment (ROI). The guide says that teams starting this way will see the best results.
2. **Make the system observable from day one.** Observability is meant to be part of the first build.
3. **Let the data drive the architecture.** Evolve the design according to what the data shows.
4. **Keep the same priorities at every scale.** The guide names a "North Star" with three parts: modular designs, comprehensive observability, and clear success metrics that connect directly to business outcomes. It applies equally to one customer service agent and to an orchestrated multi-agent research system.
5. **Gather the tools.** The guide sends builders to the Claude Developer Platform for the models, tools and technical documentation that agent implementation requires. There they can find API documentation, implementation guides and prompt engineering techniques.
6. **Equip the agent for its work.** For giving agents specialized knowledge, workflows and tool integrations, the guide points to Agent Skills.

According to the guide, these resources serve a team that is prototyping its first single-agent system as well as a team that is scaling to multi-agent architectures.